**I grouped the Compliance API's Security posture controls by `section`, expecting the same rows my manager sees on the Security posture page. They don't line up. Is there a mapping?**

You can't get the page's rows from this response. The page arranges controls by product, and it does not build those groups from sections alone, so the product groups cannot be reconstructed from what the endpoint returns.

`section` is the response's one grouping field; for example, the `sso_enabled` and `directory_sync_enabled` controls both carry `"section": "identity_access"`. Tallying by `section` is a valid breakdown. It simply yields different rows from the page's, so present it as a breakdown by section rather than as a copy of the page's product view.